When a teammate needs to look at API token counts or spending in the Claude Console, the thing to check is that teammate's user role. Holding Developer, Billing, or Admin is what makes those figures visible. These are the roles listed for Usage and Cost reporting, the feature that covers the Usage page (platform.claude.com/usage) and the Cost page (platform.claude.com/cost).